Pasting links by hand has become routine at a music-gear rental shop. Its agent calls a custom inventory tool that returns a link to each amplifier's manual, and a clerk copies the link into the chat so that the agent can open it. The developer wants code to do this step.

The shop runs Claude Managed Agents (beta, header `managed-agents-2026-04-01`) with async tools, where a URL in a custom tool's result might not count as one that appeared in the session. The automated version has two steps, in this order:

1. Check that the URL is one the application expects. The shop compares it with its list of manufacturer sites.
2. Send the URL that passed the check in a `user.message` event.

Forwarding every link unchecked skips a required step: the check comes before the message that gives web fetch the URL.